**Where to watch multimodel patterns explained**

During October 21 to 23, 2026, Anthropic tested Claude Opus 5.5 directing Claude Haiku 5.5 subagents on Claude Managed Agents, both at `medium` effort. With a delegation prompt, that setup cost 32% less than Claude Opus 5.5 alone at `medium` and passed 4.2 percentage points fewer attempts on an internal coding benchmark. This arrangement is the orchestrator, one of the two shapes in which a second model was measured, and the advisor is the other. Developers who prefer a walkthrough of both can watch Anthropic's webinar "Building on the Claude Platform."